What does the Activity Feed of Anthropic's Compliance API show when a person records Accepted risk, with no end date, on a Security posture control that had no attestation? The excerpt below omits the other standard Activity object fields. The person is described by four details under a `user_actor`, and the activity ends at `status`, without `previous_status` or `review_date`. Its type is `org_security_control_attestation_updated`.

```json
{
  "type": "org_security_control_attestation_updated",
  "actor": {
    "type": "user_actor",
    "email_address": "priya@example.com",
    "user_id": "user_01WxYzAbCdEfGhJkMnPqRsTu",
    "ip_address": "192.0.2.34",
    "user_agent": "Mozilla/5.0..."
  },
  "control": "directory_sync_enabled",
  "action": "attested",
  "status": "accepted_risk"
}
```